**quote-build, the ERP and the margin line**

`quote-build`, the make-to-order quoting skill in Anthropic's Claude for Manufacturing plugin, writes nothing back to the plant's ERP system. The quote is a document that the estimator files and sends. Rates are resolved according to the plugin's `shared/secret-config.md` file and are shown only where its audience rule allows. The margin line belongs on the internal cost-basis sheet, the document the estimator keeps, and never appears on the customer-facing quote.